# Worked example: a reorganization and a smart reports delegate in Claude Enterprise

Priya leads support at a company on a Claude Enterprise plan. She is a smart reports delegate, which means she can run reports on how Claude is used without being an admin, limited to her assigned scope. Her scope is one group, Support East.

**The group is deleted.** The company merges its support teams, creates a group called Support Global, and deletes Support East. The deleted group disappears from Priya's row in **Manage access** and from her selections. A department or cost center value that stopped existing would vanish the same way.

**A report is refused.** Priya tries to run a report with the Support East selection she had made earlier. Since that selection no longer exists, the report is refused and she can pick again.

**The scope is updated.** Marco, an Owner, goes to **Analytics > Smart reports**, clicks **Manage access**, opens Priya's row, and chooses Support Global. This new selection replaces her previous scope. The reports she ran before the change remain available to her.

**A question about names.** Priya runs a report on Support Global and asks Marco why it shows no individual names or emails. A delegate sees those only when the organization's **Allow attribution to individual users** setting is on. That setting is off by default, and the company has never changed it. Marco also points out that smart reports are meant for understanding adoption and planning investment in Claude, and should not be used to evaluate individual performance or make employment decisions.